`sanitize_suggestion_chips`, in `commerce_common/fencing.py` of anthropics/commerce-agents, cleans the tappable suggestion chips that a commerce agent offers. It runs on `PresentSuggestionsPayload`. Invisible and control characters are taken out, whitespace is collapsed, and empty chips are dropped. Each chip is limited to 80 characters, and at most four are kept. If no chip survives sanitizing, the payload fails.